**Q: If I use the simplification agent in PR Review Toolkit, it's meant to keep my code doing the same thing, right? I only want it easier to read.**

Right. Code Simplifier, an agent in the PR Review Toolkit plugin, suggests clarity improvements while preserving the code's functionality. Its suggestions aim at making the code clearer, and what the code does is meant to stay as it was. Among the six specialized pull request review agents in the plugin, Code Simplifier is the one devoted to simplification opportunities. PR Review Toolkit is listed in the Claude plugin marketplace on claude.com.